**Q: In Code Mode, I assumed that answering No at a prompt skips that one call, and that `Esc` undoes everything. Is that how it works?**

Neither is right. In Claude Code's experimental Code Mode, Claude's JavaScript makes the tool calls, and a call can prompt you while the code is running. Answering **No** without a comment, or pressing `Esc`, stops the code. Nothing is undone: changes from calls that already finished stay in place.

To refuse only the one call, answer **No** with a comment. That call is refused, and the code can continue with its other calls.

Check the label on the prompt first. These results apply to prompts that aren't labeled as coming from a subagent.